During review of a Compose file for a campground's reservation assistant, one line looks wrong to the reviewer. A container is told to use `http://localhost:8080`, but the program listening on port 8080 is defined as a different service.

The file follows the quickstart for MCP tunnels on Claude Platform (research preview, access by request), which connect Claude to a private MCP server. The tunnel stack has two containers, the `mcp-proxy` service and this one:

```yaml
  cloudflared:
    image: cloudflare/cloudflared@sha256:0e56c13c7058fcef9c4f0e7d83372f82330548dbf8f8b366f3d8b506526d93b2
    command: tunnel --no-autoupdate run --url http://localhost:8080
    environment:
      - TUNNEL_TOKEN
    network_mode: "service:mcp-proxy"
    restart: unless-stopped
```

The `localhost` URL goes together with `network_mode: "service:mcp-proxy"`, which places `cloudflared` on the network of the proxy service, and the proxy listens on `:8080`. The image is pinned by digest. `TUNNEL_TOKEN`, the token copied from the Claude Console, is passed in from the environment.